To work out which linked organizations receive a copy of a login event in the Compliance API Activity Feed, check whether the attempt succeeded. For a completed sign-in or a sign-out, the recipients are the member's organizations. For a failed attempt, they are the organizations of whichever member has the email address involved. The failure types are `sso_login_failed` and `magic_link_login_failed`, while the first rule covers `sso_login_succeeded`, `magic_link_login_succeeded`, `social_login_succeeded`, and `user_logged_out`.